Message Batches, Claude Managed Agents, and billable code execution are the features that can't bill a customer under Linked billing (Claude Platform OAuth, beta). Once you move a customer off their own API key and onto Linked billing, the cost of these three falls on you. There's also an exception that removes them entirely: an organization that Anthropic has limited to billing customers can't use these features. Weigh this cost before starting the move.